**A map that can't load its data**

A regional manager asks Claude for a map of store locations, and the picture in the chat can't fetch the outside map data or fonts. She passes the problem to the network team.

In Claude Desktop on third-party (3P) 20.3155.0 or later, a drawing in a conversation can load code libraries, map data, and fonts from six public sites:

```
cdnjs.cloudflare.com
cdn.jsdelivr.net
unpkg.com
esm.sh
fonts.googleapis.com
fonts.gstatic.com
```

The team checks two gates. An entry of `allowedEgressHosts` that isn't an object must allow the site, for example `"*"`, and the perimeter firewall must allow it too. With no list, drawings in tasks and chats reach no site, although one in a Code session on a device configured only by the local configuration file can reach all six. With `disableNonessentialServices` set to `true`, drawings reach no site. Before version 20.3155.0, a drawing's frame has no network access.